**Review of a draft rollout plan for Claude Tag**

An administrator of a Claude Enterprise deployment drafted a plan for Claude Tag, the beta feature on the Team and Enterprise plans that lets teams work with Claude inside Slack. The reviewer's comments follow each line.

> "Our existing structure carries over, so no review is needed."

The first half is usually right. The organization boundary, groups and roles, governance posture, caps, and visibility pieces tend to stay as they are, since they follow your objectives and not the product lineup. The conclusion is wrong, because carry-over is only the typical result. Re-check those settings against what is new here.

> "The product brings nothing of its own to configure."

This skips the question "What does it carry?" For any new Claude product, ask whether it comes with its own settings or connectors, which would mean re-running your earlier decisions on them, and whether it needs more specific grants.

> "The grants we gave individual members will cover Slack channels."

They cannot. Claude Tag is channel-scoped: its access belongs to a channel. It inherits little from the per-member setup, so each channel that gets it needs fresh configuration.

> "Since it is configured fresh, none of our earlier settings apply."

That overcorrects. Model access settings and the role capability continue to apply to Claude Tag.

> "Each team member will connect Claude to their channel's tools."

Assign this to a Primary Owner or Owner. That person grants Claude access to the selected Slack channels and connects it to the tools, data, and codebases they choose.